**Is there a way to pull free stock photos into Claude while I'm putting together a blog post?**

Yes. The Claude marketplace lists an Unsplash plugin at claude.com/marketplace/plugins/unsplash under the tagline "Find and use free HD images." It lets you find and use high-quality, free images from Unsplash. The listing calls it "Your visual companion for creating websites, blog posts, presentations, and more," so a blog post is one of the uses it names directly. The marketplace page has an "Add to Claude" link that opens in a new tab.